**How to migrate traced Claude API calls from raw HTTP to the Anthropic PHP SDK**

A PHP service that calls the Claude API through a hand-written HTTP layer links Claude's API spans to its own OpenTelemetry trace by editing headers. Once it adopts the Anthropic PHP SDK, the link comes from where the call is made. (A span records one operation, and a trace is a tree of related spans.)

**1. Find the header injection.** Without the SDK, whether through raw HTTP or another client, the active span's trace context is copied into the request headers by `OpenTelemetry\API\Trace\Propagation\TraceContextPropagator`:

```php
TraceContextPropagator::getInstance()->inject($headers);
```

Keep this line for every request that still bypasses the SDK.

**2. Open and activate an application span.** Get a tracer from `Globals`, start a span, and call `activate()`, which returns a scope.

**3. Make the SDK call while the span is active, and clean up in `finally`.** This version sends a user message to an existing session, `$session`, through the SDK's beta namespace:

```php
use OpenTelemetry\API\Globals;

$tracer = Globals::tracerProvider()->getTracer('my-service');
$span = $tracer->spanBuilder('summarize_issues')->startSpan();
$scope = $span->activate();

try {
    $client->beta->sessions->events->send(
        $session->id,
        events: [
            [
                'type' => 'user.message',
                'content' => [['type' => 'text', 'text' => 'Summarize the open issues']],
            ],
        ],
    );
} finally {
    $scope->detach();
    $span->end();
}
```

**4. Check the shape of the trace.** Expect three levels: `summarize_issues` at the top, the SDK span within it, and the API span within the SDK span.